Prosper Global is a large humanitarian organization with global operations, listed as located in North America, that runs more than 200 programs across 30+ countries. It is the subject of a Claude for Nonprofits case study on claude.com. That case study describes how Claude helps the teams behind CARM, Prosper Global's Community Accountability Reporting Mechanism, translate, tag, and grade the feedback that communities send in.